Nothing has been changed yet in a museum's Claude-powered audio-guide script writer. The developer wants a starting score and wonders how many files the test script has to emit before a report is possible.

For a baseline-only eval built with the claude-api skill's `/claude-api build-eval`, two outputs satisfy the report builder:

```text
baseline/results.jsonl
baseline/traces/<id>_rep<k>.json
```

`results.jsonl` carries per-case scores, performance metrics and tags, and `traces/` holds each case's transcript. Attempts that fail before producing a scorable output are logged separately in an `errors.jsonl` sidecar.

The files that describe an edit have no role yet: `change.md` (what changed and why), `change.patch` (a unified diff) and the before/after snapshot pairs. They matter from the moment a `v1/` directory is added, whether by hand or by `/claude-api hillclimb`.